**Q: What files does `pulse_compute.py` write, and is Claude allowed to tidy up the numbers?**

`pulse_compute.py`, the compute engine of the morning-plant-pulse skill in Claude for Manufacturing, writes three files. `figures.csv` has one row per number with its filter, `pulse_model.json` holds everything the page shows, already computed, and `day_records.json` holds one day record per covered day. Tidying is ruled out: the skill tells Claude to build the page from `pulse_model.json`, quote `figures.csv`, and never recompute, retype or round a number it holds. Claude keeps judgment over four things: the wording, which exceptions are significant, the reschedule move and the publish.